Two administrators at a wedding-venue marketplace disagree about what happened to a credential last Friday: one says it was switched off, and the other says it was removed. Meanwhile the weekly report fails with a 401 from the Compliance API:

```text
API key has been deactivated.
```

This `authentication_error` message covers both accounts, since it means the key has been disabled or deleted. The remedy depends on which one occurred. A key that was only disabled can be re-enabled, after which the request can be resent. A deleted key cannot be restored, so the team must create a new key and switch the integration to it.

The message has two siblings with the same status and type, `API key is invalid.` and `API key has expired.`, and each has a different fix. Automatic retries help with none of the three.